# Questions and answers: non-beta features of the Claude API Java SDK

**Does strict tool use require the beta client in Java?**

No. It is called through `client.messages()`, and the tool is defined with `Tool` and `Tool.InputSchema`, the nested type for the tool's input schema.

**How is tool search added to a request?**

Import `ToolSearchToolRegex20251119` from `com.anthropic.models.messages`, set its type, and add it like any other tool. The feature is non-beta.

```java
.addTool(ToolSearchToolRegex20251119.builder()
    .type(ToolSearchToolRegex20251119.Type.TOOL_SEARCH_TOOL_REGEX_20251119)
    .build())
```

**Which classes does a request with Agent Skills need?**

Three are involved: `SkillParams`, `ContainerParams` and the code execution tool `CodeExecutionTool20260521`. Agent Skills are non-beta in the Java SDK.

**After a skill writes a file, how does the application get it?**

It passes the file's id to the files client with `client.files().download(fileId)`.

**Where are user profiles managed?**

They have their own accessor on the client, `client.userProfiles()`, which offers `.create(...)`, `.retrieve(id)` and `.list()`. No beta path is involved.

**How does a message request refer to a profile?**

Take the profile id that was returned and set it on the request builder by calling `.userProfileId(id)` on `MessageCreateParams`.

**Which `MessageCreateParams` is correct for these four features?**

The one in `com.anthropic.models.messages`, which pairs with `client.messages()`. A class of the same name in `com.anthropic.models.beta.messages` pairs with `client.beta().messages()`, so an automatic import deserves a second look.